A payments startup had a slowdown overnight, and nobody noticed until customers wrote in. Priya, the engineer on call, already has a Better Stack chart that showed the problem clearly. What she lacks is a warning that fires when the line crosses a limit.

The Better Stack plugin for Claude includes a skill for this job, named chart-alerts. Its marketplace listing calls it a guide for creating and managing Better Stack chart alerts. The listing says to load it when a user asks to set up alerting, to create alerts on charts, or to configure monitoring thresholds. Priya's request matches directly: with the plugin added, she can ask Claude to create an alert on that chart, which is one of the situations the chart-alerts skill is written for.